A summary that the add-in added to the Instructions field in Claude for Outlook's Settings can originate in the user's own edits to drafts. Those edits were stored on the device and sent to the model endpoint configured for the Claude for M365 deployment, where they were used to build the preferences being summarized. The feature responsible is learning draft preferences, which stays off unless Anthropic enables it.